**`redact_content`, `public_projects_enabled`, `web_search_enabled` and `geolocation_enabled`**

These four update types can appear in the `updates` array of a `claude_organization_settings_updated` activity, which the Compliance API returns from `GET /v1/compliance/activities`. `redact_content` covers the organization's content-redaction setting, `public_projects_enabled` covers public projects, `web_search_enabled` covers web search, and `geolocation_enabled` covers geolocation. All four are on/off settings, so `current_value` (after the change) and `previous_value` (before it) are optional fields holding a boolean or null.

```json
{ "type": "public_projects_enabled", "current_value": false, "previous_value": true }
```